After an upgrade to the new projects experience, a claude.ai project may be split across two rows of a Claude Enterprise usage or cost report, because the Usage and Cost Analytics API can list it under two IDs. Projects in the new experience are recognizable by IDs beginning with `chan_`. To learn what one of them is called, send a request to the Claude Enterprise Analytics API's Get Project Usage endpoint under the report's Analytics API key; some projects may have no name in the response. Grouping these reports by project is a beta feature.